An operations analyst is drawing up an inventory of the software her company connects to Claude. For the link to the team's project tracker, she needs to record how many separate actions it offers and which kinds of records they touch.

The Linear connector for Claude, found in the Claude marketplace on claude.com, lists 22 tools, each one a named action such as `get_issue` or `list_teams`. They fall into these areas:

- Issues: 5 tools
- Issue statuses and labels: 3 tools
- Projects: 4 tools
- Comments: 2 tools
- Documents: 2 tools
- Teams: 2 tools
- Users: 2 tools
- Cycles: 1 tool
- Documentation search: 1 tool

Her inventory entry for the Linear connector therefore reads 22 tools, with issues and their statuses and labels making up eight of them.